On the first day of a Claude Enterprise rollout, a hospital network's IT administrator is asked by the budget office to put a ceiling on spending immediately. He has no idea what number to choose.

Anthropic's August 2026 cost guide generally suggests working through Claude Enterprise's cost controls in order. Access gating comes first and decides which groups and custom roles can use products such as Claude Code and Claude Cowork. Model controls come second and cover which models a team can access and which one a new conversation starts on. Hard spend caps, which place ceilings on usage, come last.

The reason Anthropic gives is that it is hard to set a sensible limit before seeing a month of real usage. The administrator can gate access and set models first, then choose caps from the observed baseline.